**Q: Where do I set the filename when my MCP App downloads a file in Claude? I don't see a separate name field in the request.**

The name comes from the `uri`. In an `app.downloadFile` request, the last path segment of a file's `uri` becomes the saved file's name, so end it with a name and an extension:

```ts
resource: {
  uri: "file:///report.csv",
  mimeType: "text/csv",
  text: "item,quantity\nmilk,2\n"
}
```

This file is saved as `report.csv`. Always include `uri`, because an item without one is malformed and the promise rejects with `Invalid params for ui/download-file`. Choose the extension with care as well, since Claude refuses names that end in blocked extensions such as `.exe`, `.bat`, `.js`, `.jar`, `.dmg`, and `.lnk`.